"Retrieve Meeting Details and Subscribe to Events" is a use-case guide in the `general` skill of the Zoom plugin, a partner-built Claude plugin kept in the GitHub repository anthropics/knowledge-work-plugins. The guide walks through the ways to retrieve Zoom meeting details and subscribe to events. It opens by noting that "subscribe to events" has multiple meanings in Zoom and that each meaning requires a different combination of the plugin's skills.